Boxes placed side by side on a pitch slide need the same top position, the same internal padding and, where possible, the same height. When boxes are stacked one above another, four other properties have to agree: box width, left margin position, bullet indentation and the position at which text starts. Both lists are the Alignment Principles of the pitch-deck skill, which Anthropic includes in the Pitch Agent plugin of its financial-services GitHub repository.